**Memo to the finance team: the monthly ceiling on Claude API costs**

You asked whether anything caps what engineering can spend on the Claude API in a month. Something does, and this memo explains what it is and where to read it.

*The cap.* Anthropic calls it a spend limit: the maximum monthly cost for API usage. It is one of two kinds of control that the Claude API enforces, the other being rate limits. The two exist together to prevent misuse and to manage capacity.

*Where our figure comes from.* Claude API limits are arranged in usage tiers, and every tier carries its own spend limits. Nobody on our side picked a tier when we signed up, because an organization is placed on one automatically. That placement is not permanent. An organization can move to a higher tier over time, so a figure copied into a budget spreadsheet this quarter should be checked again before it is reused.

*Where to read it.* The Claude Console, Anthropic's web interface for our account, has a Spend limits page at https://platform.claude.com/spending/spend-limits. Please treat that page as the reference for our current limit.

*A way to lower the bill.* Our nightly report generation does not need immediate answers. The Message Batches API (`POST /v1/messages/batches`) processes large volumes of Messages requests asynchronously with a 50 percent cost reduction, and engineering plans to move that job onto it.